**My second session can't find the notes the first one wrote**

*Yesterday's Managed Agents session saved a scratch file to disk. Today I started another session in the same cloud environment and the file is missing. Is something broken?*

Nothing is broken. In a cloud environment, Claude Managed Agents (beta) gives each session a separate, isolated Linux container, and sessions do not share filesystem state. Today's session has its own container, so it cannot see a file that yesterday's session wrote with `bash` or the file tools, even though both used the same environment.

Memory stores are the exception. Every session that attaches the same memory store shares it. Keep that in mind in both directions: it is shared state when you want it, and container isolation does not separate sessions with respect to that store.